So that an incident message and its charts never contradict each other, any number in a chart's caption has to be present in the message text as well. The caption itself is one line: takeaway first, then time window and where the data came from. A dated title states the finding in plain words and never the metric id, times on the axis are absolute, and a single named timezone applies throughout. Anthropic's claude-tag-oncall plugin sets these rules in `references/charts.md`.